**Decision guide: what to do after Claude draws your theory of change**

Once Claude has drawn a program's theory of change in chat (boxes from inputs to impact, joined by clickable arrows that show assumptions), the next request depends on where the work is headed.

| You need | Do this | Result |
|---|---|---|
| A picture for a slide | Hover over the chain and use the copy option | An image of the chain |
| To click through it again later | Ask Claude to turn it into an artifact | A version you can reopen |
| Text for a proposal | Ask Claude for the narrative version | Paragraphs built from the boxes and arrows |
| Material for an evaluation conversation | Ask for one measure per weak arrow | A data plan |
| To test a program change | Describe the change and ask for a redraw | A revised chain |

**Narrative version.** The paragraphs Claude writes are a starting draft for the logic model section of your next proposal.

**Data plan.** Claude takes the assumptions it flagged as shakiest and proposes one concrete thing to track for each. A suitable prompt is: "For each of the arrows you flagged as weak, give me one thing I could measure this year to know whether the assumption is holding."

**Redraw.** For a youth mentoring program, the request might read: "Redraw this with a family engagement component added alongside the mentoring. What new assumptions does that introduce, and does it change any of the existing arrows?" Claude places the new component in the chain and surfaces the assumptions it brings with it, alongside those that were already there.